**Q: Does `permission_policy` go inside `input_schema` or next to it? I'm defining my first custom tool for Claude Managed Agents.**

Next to it, as an object of its own. A custom tool is one that your application runs, and it is an entry in the agent's `tools` array with `"type": "custom"`, a `name`, a `description`, an `input_schema` and the `permission_policy`:

```json
{
  "tools": [
    {
      "type": "custom",
      "name": "get_weather",
      "description": "Fetch current weather for a city.",
      "input_schema": {
        "type": "object",
        "properties": {
          "city": { "type": "string", "description": "City name" }
        },
        "required": ["city"]
      },
      "permission_policy": { "type": "auto" }
    }
  ]
}
```

The policy type is `always_allow` (the default), `always_ask` or `auto`. Updates replace `tools`, and an update that omits a custom tool's `permission_policy` silently resets it to the default, so include it every time.